When the `availableModels` allowlist blocks a subagent or teammate model override, Claude Code doesn't fail the request. It runs the subagent or teammate on a fallback model. Interactive sessions show a warning when a top-level subagent's model is substituted, but a teammate's fallback goes unreported. On the Anthropic API and Claude Platform on AWS, where Claude Code can substitute the newest permitted version of a family, a blocked family alias follows that substitution instead. Before v2.1.222, an alias fell back like any other blocked value on every provider.